**Is there a way to dictate to Claude Code without holding a key down the whole time? My thumb gets tired.**

Yes. Voice dictation in the Claude Code CLI has a tap mode, which toggles recording with a single keypress. You tap once to begin, say what you want, and tap a second time to send the prompt. Nothing has to stay pressed while you talk.

This differs from hold mode, the default push-to-talk mode, where recording runs only while the key is down and begins after a brief warmup. Tap mode skips that warmup entirely. Switch to it with `/voice tap`. The second tap submits the prompt only when the transcript has at least three words. Dictation in either mode requires signing in with a Claude.ai account and a local microphone.